**Our local MCP server needs a short-lived token in an environment variable. Must I hardcode it in `env` in the Claude Desktop on 3P managed configuration?**

No. A `stdio` (local command) entry in `managedMcpServers` accepts `envHelper`, a script that prints environment variables to stdout as a JSON object:

```json
{"API_TOKEN": "abc123"}
```

Claude Desktop on 3P runs the script when the local server starts and caches the result for `envHelperTtlSec`. Its values take priority over `env`.

If a bootstrap server delivers `envHelper`, the user must approve the value before it applies, unless machine-scoped device management set that server's address; `trustBootstrapDelivery` overrides this default. No approval is needed when the value comes from an MDM profile, the local configuration file or the Enterprise Admin Console.